**What startup checks cover in each `egress.mode`**

Startup checks are connection tests that a self-hosted Claude Managed Agents sandbox runs on Kubernetes against addresses that should be blocked. One successful connection keeps the sandbox from starting.

| Mode | Tested |
| --- | --- |
| `publicInternet` | The cluster's API Service and cloud metadata services |
| `closed`, `gateway` | The same, plus internet and DNS addresses |

The mode comes from `egress.mode` in `cma-values.yaml`, and no value of it skips the API Service and metadata tests.